**Breaking down Claude Code usage by repository**

A platform team that sends OpenTelemetry data from many Claude Code users to one collector may want to see which repository each session worked in. Claude Code can tag both metrics and events with the repository's identity under keys that begin with `vcs.`. Those keys go to your own exporters and nowhere else; Anthropic leaves all of them out of its telemetry. The tagging is off by default and needs v2.1.269 or newer. To turn it on, set this variable:

```bash
export OTEL_METRICS_INCLUDE_REPOSITORY=true
```